Does a Claude agent do all of its reasoning up front and then run its tools without further thought? It doesn't have to. With thinking, the Claude Platform feature that lets Claude reason before answering, an agent can also reason in the middle of a task, between one tool call and another. The application must send the thinking blocks back while the tool loop is running. Anthropic demonstrates this mid-task reasoning with a small inventory agent, in the example called "Build an agent that thinks across tool calls".